**Claude Desktop opens but shows nothing or doesn't respond**

A blank or stuck screen at launch calls first for a restart of Claude Desktop. After that, look for an update and restart again when it is ready. Linux users update with apt, and Windows users who installed from the Microsoft Store update there. Other Windows installs reach the update item by pressing **Alt** and choosing **Help > Check for Updates…** in the menu, while the macOS menu bar offers it as **Claude > Check for Updates…**.